**What kinds of React Native apps does the Zoom plugin's Meeting SDK reference have in mind?**

Four. The partner-built Zoom plugin, a Claude plugin for planning, building and debugging Zoom integrations that lives in Anthropic's knowledge-work-plugins GitHub repository, lists these high-level scenarios in its React Native Meeting SDK reference:

1. A customer-facing mobile attendee app, where users join meetings from an in-app schedule.
2. A mobile host operations app, where an authenticated operator starts scheduled sessions from mobile.
3. A kiosk-style controlled join flow, where the app runs in a constrained device mode.
4. A support/field workforce app, where agents join support calls and optionally use share and chat controls.